**Q: With an expiring upload in Claude's Files API, the timer resets whenever a message uses the file, like a cache, doesn't it?**

It doesn't. The countdown for `expires_in_seconds` runs from the moment of upload, and the value can't be changed later. You pick it once, in the upload request, and the file keeps that expiry however often you use it.

The value must be a whole number of seconds. The shortest allowed is 3,600 (1 hour) and the longest is 7,776,000 (90 days). If a file has to stay usable beyond 90 days, upload it without `expires_in_seconds`, and it persists until you delete it.

One caution: Files API expiry is not a guaranteed-deletion control, so don't assume it serves as one for data handling.